**Picking up a multi-turn job after bad tool JSON**

Several tool turns have completed when unparseable tool input raises `ValueError` in a streaming Python tool runner (the beta Claude API helper). Looping over the same object again is impossible once it is consumed, and the Python runner offers no `params` read to recover the messages. Progress survives only if the application copied each turn into its own list along the way. That mirrored history seeds a new `tool_runner` call.

```python
def new_runner(history):
    return client.beta.messages.tool_runner(
        model="claude-opus-5-6", max_tokens=64000,
        tools=tools, messages=history, stream=True,
    )
```